**Q: Our build machines need temp files in a specific location, and I'd also like to stop Claude Code from running things in the background. Are there switches for either?**

Yes, Claude Code has an environment variable for each, according to its changelog. Version 2.1.5 added `CLAUDE_CODE_TMPDIR`, which overrides the temp directory that Claude Code uses for its internal temp files. The changelog describes it as useful for environments with custom temp directory requirements. One release earlier, version 2.1.4 added `CLAUDE_CODE_DISABLE_BACKGROUND_TASKS`. That variable disables all background task functionality, and this includes both auto-backgrounding and the Ctrl+B shortcut for sending work to the background.